**Prompts recorded, replies absent, in a PHP storefront**

A vintage-clothing shop built in PHP streams Claude's product descriptions into its admin page. The owner's developer turned on content mode so that OpenTelemetry spans would include prompts and responses, replacing the `metadata_only` default. Still, the spans for streamed requests hold no model response.

The thing to check is how the code reads the stream. In content mode, the Anthropic SDK puts the response on a stream's `anthropic.messages.create` span only when the stream is read with `messages.stream()` or its equivalent. For this shop, the PHP method is `messages->createStream()`.

The other equivalents are `Messages.NewStreaming()` in Go, `messages().createStreaming()` in Java, `Messages.CreateStreaming()` in C#, and `create_stream(params).accumulate()` in Rust. The span also ends only once the stream is fully read or closed. Content mode itself can be set with `ANTHROPIC_OPEN_TELEMETRY_TRACES_CONTENT_MODE=content`.